**`helm install` and `helm upgrade` for `closed` egress in Claude Managed Agents**

`helm install` applies `closed` egress mode, which blocks sandbox internet access, on a first Kubernetes install of self-hosted Claude Managed Agents. Edit `cma-values.yaml`, then install the sandboxes chart in the usual way:

```bash
helm install cma kubernetes/chart --namespace cma -f cma-values.yaml --wait
```

`helm upgrade` does the job on an install that already exists, after the sandboxes of earlier sessions have been removed. That switch permanently erases every session's `/workspace` files.

```bash
helm upgrade cma kubernetes/chart --namespace cma -f cma-values.yaml --wait
```